Users of an engineering calculator app complain about waiting for answers from Claude Opus 5.5. The product manager asks how much faster replies could get and what accuracy would be lost.

Lowering the `effort` parameter reduces how much thinking, tool calling, and self-verification the model does, and is often faster. Anthropic compared Claude Opus 5.5 at `low` with its default, `medium`:

| Benchmark | Time for a typical task at `low` | Score at `low` | Attempts per task |
| --- | --- | --- | --- |
| DRACO | 84% less | 13.3 points lower | 3 |
| HLE | 30% less | 3.4 points lower | 3 |
| Internal physics problems | 47% less | 14.0 points lower | 4 |

Time saved and accuracy lost do not move in step. The physics set lost the most points while saving much less time than DRACO. The team should time and grade its own calculation questions at both levels before changing the setting.